The `scripts/` folder of the instrument-data-to-allotrope skill, part of Anthropic's bio-research plugin, contains four Python scripts for working with Allotrope Simple Model (ASM) data:

- `convert_to_asm.py` is the main conversion script.
- `flatten_asm.py` converts ASM to 2D CSV.
- `export_parser.py` generates standalone parser code.
- `validate_asm.py` validates ASM output quality.

The folder sits beside `SKILL.md` and `references/` in the skill's directory.